**Fixed tools, daily context, live conversation**

A shop assistant built on the Claude API might keep the same tool definitions permanently, refresh its catalog summary once a day, and add messages on every turn. Each place where the rate of change steps up is a boundary worth caching at. The top-level `cache_control` field (automatic caching) cannot cover them all, because it yields only one breakpoint. Multiple boundaries call for explicit breakpoints, written as `cache_control` on individual blocks.

```json
"system": [
  {"type": "text", "text": "<fixed instructions>", "cache_control": {"type": "ephemeral"}},
  {"type": "text", "text": "<daily catalog>", "cache_control": {"type": "ephemeral"}}
]
```